Tomás, a freelance developer, built a report of a tutor's Zoom sessions with a single request, and the tutor says some lessons are missing. The report comes back in pages, and Tomás read only the first. The usage reporting guide in the Zoom plugin for Claude handles this with a `do...while` loop over the meetings report:

```javascript
const meetings = [];
let nextPageToken = null;

do {
  const response = await axios.get(
    'https://api.zoom.us/v2/report/users/me/meetings',
    {
      params: {
        from: fromDate,
        to: toDate,
        page_size: 300,
        next_page_token: nextPageToken
      },
      headers: { 'Authorization': `Bearer ${accessToken}` }
    }
  );

  meetings.push(...response.data.meetings);
  nextPageToken = response.data.next_page_token;
} while (nextPageToken);
```

The token begins as `null`. Each call appends `response.data.meetings` to the array and takes the next token from `response.data.next_page_token`. The loop repeats until Zoom returns no token, so every page ends up in `meetings`.